**Q: My script reads `id` from the Claude Compliance API's response after deleting a project document. I believe that field is deprecated and `claude_project_document_id` holds the same thing. Correct?**

That's correct on both counts. In `DocumentDeleteResponse`, the object returned for a project document deletion, `id` is marked deprecated and `claude_project_document_id` should be used instead. The two fields always have the same value, which is the ID of the project document that was deleted:

```
claude_project_document_id: string
id: string
```

Because the values always match, changing your script to read `claude_project_document_id` gives it the same document ID that it gets today. This deprecation notice is on the `id` field of the delete response.